Before letting her team add the ngrok plugin to Claude, a platform manager wants an inventory of everything new it could set up in their account. Reading is one thing, but she wants to know exactly which kinds of objects it has tools for making.

The ngrok plugin's listing in the Claude marketplace shows five creation tools, each beginning with `gw_create_`:

```
gw_create_cloud_endpoint
gw_create_ip_policy
gw_create_ip_policy_rule
gw_create_secret
gw_create_vault
```

The names give her the inventory: cloud endpoints, IP policies, IP policy rules, secrets and vaults. IP policies and their rules have separate tools, `gw_create_ip_policy` and `gw_create_ip_policy_rule`, and so do secrets and vaults, with `gw_create_secret` and `gw_create_vault`. She can write those five object types into her review notes.